**Working inside the sandbox: files, shell and oversized output**

Six of the eight built-in tools in Claude Managed Agents (beta) handle files and commands. They belong to the toolset `agent_toolset_20260401` and are enabled by default once that toolset is in the agent's configuration.

Two tools locate things. `glob` matches files quickly by glob pattern, so it answers the question of which files exist under a given naming scheme. `grep` searches text with regex patterns, so it answers the question of where a piece of text occurs.

Three tools handle file contents. `read` reads a file from the sandbox filesystem, `write` writes a file to the sandbox filesystem, and `edit` changes a file by string replacement.

The sixth, `bash`, runs bash commands in a shell session. One arrangement deserves attention: in a session with async tools, the agent makes its tool calls from scripts, and several scripts can use the shell.

Any tool can produce more text than is passed along in full. The threshold is 100,000 characters, or roughly 25,000 tokens. Output beyond that length is saved automatically to a file in the sandbox, and the model receives a truncated preview along with the path of that file. The complete output remains available at that path for the model to read.

Consider a test suite started through `bash` that prints 300,000 characters. The preview shows only part of the run, while the saved file holds all of it, including failures that fall outside the preview.